An engineering manager reviews the add-ons that his team wants to use with Claude. One request is for a plugin that helps with a spreadsheet-style table library, and he has two questions before approving it: has anyone checked who made it, and how is it classified in the catalog?

The plugin is Handsontable Skills, and its Claude marketplace listing answers both. Its developer tier is Verified. The marketplace explains the label this way: "Verified plugins come from developers whose identity Anthropic has verified." So the label tells the manager that Anthropic has confirmed who the developer is. As for classification, Handsontable Skills appears under two categories, Code and Databases. The plugin itself supplies Claude skills for Handsontable DataGrid, a JavaScript data grid component, and HyperFormula, a headless spreadsheet calculation engine.